Background programs launched by a hook at the end of a session can be cut off on the Claude Code self-hosted runner. Since the November 30, 2026 release, Claude Code 2.1.333, this has applied on some Linux hosts when the hook runs past its time limit. The post-session hook is the alternative for such work; otherwise the `SessionEnd` hook has to complete within its limit.